`anthropic-java` is one of three artifacts that make up the Anthropic Java SDK, alongside `anthropic-java-core` and `anthropic-java-client-okhttp`. It contains no logic of its own. Its role is to depend on the other two and expose their APIs. Because the SDK is divided this way, a project can replace the default HTTP client and avoid pulling in dependencies it doesn't need.